Three out of five criteria is the minimum for the top grade that the Brand Voice plugin gives a brand guideline section. The five tests are no unresolved conflicts, instructions that are specific and actionable instead of vague principles, consistency between document analysis and conversation analysis, explicit guidance in at least one source labelled AUTHORITATIVE, and three or more corroborating sources. A section that passes at least three counts as well-supported and actionable, and the plugin's confidence scoring methodology calls that level High confidence. Brand Voice is a Tribe AI plugin for Claude Cowork.